An organization that wants its own MCP server allowlist to be the sole list in force in Claude Code sets `allowManagedMcpServersOnly`, a key accepted only in the managed settings the organization deploys. The list of MCP servers users may add is defined by `allowedMcpServers`, which Claude Code accepts in `~/.claude/settings.json`, `.claude/settings.json`, `.claude/settings.local.json` and managed settings.